**Q: How noisy is a 57-task eval, honestly? I keep finding "wins" that vanish the next morning.**

It is noisy enough to produce exactly that. In Anthropic's tau2-bench retail searches of September 6, 2026, run with the Claude API skill's `hillclimb` command, identical runs of a starting configuration differed by up to 5 tasks in 57; Claude Sonnet 5 at default effort spanned 42 to 47 passes. Two prompt edits on Claude Sonnet 5 looked good and then faded. An order-lookup edit scored 79.8% on two runs and 74.3% on three fresh runs. An accuracy edit in the second search scored 79.8%, then 73.7%, and was reverted. Repeat your baseline to learn its spread, and rerun any selected edit on fresh runs before you count the gain.